**Does the search result index restart with each message?**

*My Messages API conversation has two `search_result` blocks in the first user message, and a later tool result returns another. Claude's citation says `search_result_index` is 2, but that tool result only held one item. What is it counting?*

It counts across the whole request. In a `search_result_location` citation, `search_result_index` is a 0-based integer giving the cited result's position among all `search_result` blocks, in the order they appear through every message and tool result. It does not reset per message.

In your conversation, the two blocks in the first user message are 0 and 1, and the block from the tool result is 2. To resolve an index, collect all search results from the request in order and look up that position.